`←` and `/background` sessions are Claude Code conversations moved to the background with that key or that command. In v2.1.211, ending the process of such a session from outside Claude Code began marking it stopped, instead of the supervisor restarting it. A stop already recorded on disk was honored as well, with one exception: a reply you sent that was still waiting to be delivered.